`/product-legal:matter-workspace close <slug>` archives a matter in Anthropic's claude-for-legal product-legal plugin. It moves the matter's folder and logs the close date in that matter's `history.md`:

```
matters/<slug>/ → matters/_archived/<slug>/
```

The command never deletes anything. A closed matter is no longer active, but it remains readable for retention and conflicts purposes.